Priyanka maintains billing scripts, and a coworker has sent her a link to an add-on that puts a handy panel inside Claude Code. Her API key sits in an environment variable, and she wonders whether the add-on could see it.

It could. The add-on is a mod, a Claude Code plugin made of JavaScript or TypeScript event handlers, and it runs inside Claude Code with her own permissions. After it loads, a mod can read and write any file her user account can reach, launch programs, and send network requests. It can also read environment variables and settings files, so an API key stored in either place is visible to it. Priyanka should install the mod only if she trusts both the person who wrote it and the marketplace that distributes it.